**My worker was offline while a workflow ran. Can I still get the run events, or were they live-only?**

You can still get them. Claude Managed Agents (beta) exposes workflow run events (the `workflow_run.*` events for a program the agent started) in two ways: live on the session's event stream, which is the primary thread's stream, and by listing the session's events. Listing is the route for catching up. A webhook won't fill the gap, because run events don't trigger webhooks.

That session stream also delivers status events from the threads the run's agents work in. Each one identifies its thread with `session_thread_id`, spelled `sessionThreadId` in Java, `sessionThreadID` in PHP, and `SessionThreadID` in C# and Go.